The `user.interrupt` event stops the agent's open work in a Claude Managed Agents session with async tools (beta, header `managed-agents-2026-04-01`). For each thread that the interrupt reaches, it ends every open script and closes the open calls. Its scope is the set of threads that it reaches, and within those threads it doesn't single out one script: all of the open ones end.